**`policyHelper` and `wslInheritsWindowsSettings` in Claude Code**

`policyHelper` and `wslInheritsWindowsSettings` are examples of Claude Code settings restricted to OS-level policy sources. Server-managed settings, which Team and Enterprise organizations configure on claude.ai, don't honor them. Deploy these keys through MDM or a system `managed-settings.json` file instead. One more condition applies to `policyHelper`: deployed that way, it runs only when its source is the one Claude Code selects under precedence within the managed tier, where server-managed settings rank above endpoint-managed settings.